On his first day with a new legal AI setup, a solo practitioner wants to know whether he has to hunt down trustworthy collections of add-ons himself, or whether some are approved out of the box. The Legal Builder Hub plugin in Anthropic's claude-for-legal GitHub repository gives him a starting set.

The plugin uses an allowlist, a file that declares which registries, publishers and MCP connectors community skills may use. A registry is a GitHub collection of skills. The default allowlist ships pre-configured with three community registries that the repository's maintainers say they have reviewed:

- lpm-skills
- Lawvable / awesome-legal-skills
- Lawvable / agent-skills

Being listed does not bypass the install checks. He still sees each skill's raw `SKILL.md` before accepting it, and nothing is written to disk without a fresh typed `yes`.